An objective, as defined by the FDA clinical protocol template in the clinical-trial-protocol skill of Anthropic's anthropics/healthcare repository, is the purpose for performing the study in terms of the scientific question to be answered. Each one is expressed as a statement of purpose, such as to assess, to determine, to compare or to evaluate. It includes the general purpose (for example efficacy, effectiveness or safety) and/or the specific purpose (for example dose-response, superiority to placebo, or the effect of an intervention on disease incidence, disease severity or health behavior).